Geographic pinning in Claude Managed Agents works at the agent level. Placing `inference_geo` in an agent's model configuration fixes the geography that serves model requests for the sessions running that agent. A session can override the pin when it is created. An agent with no pin follows the workspace's default inference geo on each request. The `inference_geo` parameter takes `"global"` or `"us"` and is supported on Claude 4.6 and later models.